**Troubleshooting: sessions wait in the queue after an orchestrator restart**

*Applies to:* Claude Code self-hosted environments (public beta, Team and Enterprise plans) in which an orchestrator runs a `spawn-runner` hook to start on-demand runners.

**Symptom.** After the orchestrator is stopped or restarted, some sessions stay queued for about two minutes.

**Likely cause.** The orchestrator ran without `--shutdown-drain-sec`. In that configuration, `SIGTERM` or `SIGINT` makes every running hook receive `SIGTERM` immediately, and Anthropic is not told that the hook was stopped. A session whose runner never started can wait until Anthropic re-requests it, which happens after `--expected-spawn-seconds`, 120 seconds by default.

**Evidence.** On Claude Code v2.1.318 or later, the orchestrator's `ok session=` and `nack session=` log lines show the request's `CLAUDE_RUNNER_SPAWN_REASON` after `reason=`.

- `no_runner_registered` says that no runner registered for the previous request within `--expected-spawn-seconds` and that Anthropic holds no failure report for it. Among the session's earlier lines, `stop: no nack for session=` or `nack failed session=` means that no report was recorded. Following an `ok session=` line, check whether that runner started and registered in time. When no replica logged the request at all, check for restarts and `poll failed` lines.
- `hook_failed` says that the orchestrator did report the previous request as failed and retryable, for instance after the hook exited 1 or was still running when `--hook-timeout` ended. A stopping orchestrator that returns a request without running the hook produces the same value.

**Fix.** Give running hooks time to finish after `SIGTERM`:

```bash
claude self-hosted-runner orchestrator \
  --environment-secret-file /etc/claude/environment-secret \
  --hooks-dir /etc/claude/hooks \
  --shutdown-drain-sec 70
```

The flag needs Claude Code v2.1.299 or later. Older versions exit at startup with `error: unknown flag --shutdown-drain-sec`.